# Design Note: Polling Session Events in a Claude Managed Agents Helper

**Context.** A small Python helper inspects a Claude Managed Agents session (beta) by listing its events, and returns output for custom tool calls, which are calls the client runs itself.

**Decision 1: read events through the Anthropic SDK.** We call `client.beta.sessions.events.list` and iterate over `events.data`. The SDK is the recommended route compared with raw `requests` or `httpx`.

```python
events = client.beta.sessions.events.list(session_id=session.id)
for event in events.data:
    print(f"{event.type}: {event.id}")
```

**Decision 2: take result IDs from listed events.** Every event exposes `type` and `id`. The `id` of an `agent.custom_tool_use` event, such as `sevt_abc123`, is the value a result must reference. After running a call that is permitted to run, the helper sends:

```python
client.beta.sessions.events.send(
    session_id=session.id,
    events=[{
        "type": "user.custom_tool_result",
        "custom_tool_use_id": "sevt_abc123",
        "content": [{"type": "text", "text": "All 42 tests passed."}],
    }],
)
```

The output is placed in `content` as a list of blocks, here a single text block.

**Rejected alternative: raw HTTP with library timeouts as the deadline.** It is tempting to treat `timeout=(5, 60)` in `requests` or `httpx.Timeout(120)` as an upper bound on a request. They measure the wait between chunks and reset with every byte, which lets a slow, dribbling response hold the call open indefinitely.

**Rule for any future hand-rolled loop.** If raw HTTP polling is ever added, it must carry its own wall-clock limit, either by checking `time.monotonic()` in the loop and bailing out explicitly, or by wrapping the call with `asyncio.wait_for()`.